**Frames that point back to no message**

Not everything Claude Code emits through the TypeScript Agent SDK identifies a message you sent. Later replies in a turn go unmarked, since only first replies are tagged, and subagent output is unmarked too. A turn has nothing to echo if it answers none of your messages, or if the message it answers was sent with no `uuid`. The same holds for a result unconnected to your messages; the zeroed result that follows a worker process crash is one example. In all of these, `user_message_uuid` is missing, so matching code must allow for its absence.